**My command fails under srt on Linux. Bubblewrap has built-in violation reporting I can check, doesn't it?**

It doesn't. Bubblewrap, the sandboxing primitive that Anthropic Sandbox Runtime (srt) uses on Linux, provides no built-in violation reporting. The srt README recommends `strace` instead: trace the system calls and filter for `EPERM`, the error returned for blocked operations. The first command below shows all denials, the second narrows the trace to specific file operations, and the third to network operations.

```bash
# Trace all denied operations
strace -f srt <your-command> 2>&1 | grep EPERM

# Trace specific file operations
strace -f -e trace=open,openat,stat,access srt <your-command> 2>&1 | grep EPERM

# Trace network operations
strace -f -e trace=network srt <your-command> 2>&1 | grep EPERM
```